A zero data retention (ZDR) or HIPAA readiness arrangement for the Claude API limits what Anthropic keeps, but it does not promise that nothing is ever kept. Anthropic may still retain data in two cases: when the law requires it, and when Anthropic's automated trust and safety systems have flagged the data. If a chat or session is flagged, its inputs and outputs may be retained for up to 2 years, even though the organization has ZDR or HIPAA readiness in place.